**Isn't `id` the field to read after deleting an environment?**

Our cleanup job calls the Claude API to delete environments and logs `id` from the reply. A teammate says that's the wrong field, but it has always worked for me. Who's right?

**Answer:** Your teammate is. In `BetaEnvironmentDeleteResponse`, the object returned by the beta Delete Environment endpoint (`DELETE /v1/environments/{environment_id}`), the `id` field is deprecated and `environment_id` is the one to use. Your job has worked because the two always match:

```json
{
  "id": "env_011CZkZ9X2dpNyB7HsEFoRfW",
  "environment_id": "env_011CZkZ9X2dpNyB7HsEFoRfW",
  "type": "environment_deleted"
}
```

Since `id` always has the same value as `environment_id`, switching the log line to `environment_id` records exactly the identifier you were getting before, without depending on a deprecated field.